Planning next year's work on a Model Context Protocol (MCP) gateway, Svetlana reads that an extension she uses is headed for the main protocol. She is tempted to schedule around that as a certainty.

What she read is the extension's intended destination, defined in SEP-3392 (Extension Lifecycle, created 2026-09-25). The SEP that takes an extension to Beta SHOULD state whether it is meant to become Stable, remaining an extension, or to be promoted to Core, the core specification. That statement is a signal to implementers and carries no commitment. Extension Maintainers MAY change the destination during Beta, and such a change SHOULD be announced like a breaking change, which means in the Working Group or Interest Group channel. The SEP that moves the extension out of Beta makes the decision. Svetlana should watch that channel and plan for either outcome.